**Q: I've been reading about Binder Gauntlet for designing protein binders, and our GPUs all live in a shared cluster. What changes if I use the cluster instead of one GPU machine?**

One thing changes. Binder Gauntlet, the plugin in Anthropic's anthropics/life-sciences GitHub repository for designing and checking de novo miniprotein binders, calls the single-GPU setup Route A and the cluster setup Route B. In Route B, Claude Code still holds the design loop. The difference is that each GPU step listed in `steps.md` becomes one batch job. The Claude Code session writes that job, submits it with `kubectl` on Kubernetes or `sbatch` on Slurm, waits for it to finish and reads the result back. The cluster README marks Route B as written down but not yet run on a customer's cluster.